**What follows "Yes, clear context and" in Claude Code's plan menu?**

*Question:* A teammate's Claude Code shows an approval choice starting with "Yes, clear context and" after plan mode. Mine doesn't have it. What does the rest of that line say, and why is it missing for me?

*Answer:* Your teammate has `showClearContextOnPlanAccept` set to `true`. The remainder of that label tells you two things: which permission mode the session will continue in, and how much of your context the planning consumed. Choosing it approves the plan and clears the conversation context. You don't see it because the setting defaults to `false`, and with `false` the plan approval menu offers no clear-context option at all. Add `"showClearContextOnPlanAccept": true` to any Claude Code settings file to get it.